**Replaying tool-using requests without touching production**

Replaying a sample Claude API request can run its tools again, and a tool that changes real state would then alter production just to produce a cost measurement. No effort comparison justifies that. The remedies are redirecting the replay to a scratch environment or replacing the mutating tools with stubs beforehand; failing both, limit the test to safely replayable requests and disclose the limit. In an effort sweep, this rule is called the side-effect gate.